**What srt does when a rule cannot see the requests**

A network rule that must read requests is useless if the traffic stays hidden, so the Anthropic Sandbox Runtime (srt) handles such hosts strictly. SSH, SOCKS and similar tunnels that conceal requests to the host are asked about, and they are refused where a deny rule names that host. The host itself is refused unless two things hold: it is not listed in `excludeDomains` (the domains srt does not TLS-terminate), and `tlsTerminate` was already set at the moment the proxy started.